"It still answers, so why touch it?" asks the owner of a wedding-planning app, after her developer mentions that Anthropic no longer recommends the Claude model that drafts vendor emails. She would like to leave it in place until the final week.

That model is in the state Anthropic calls Deprecated: it remains functional, but it is no longer recommended, and Anthropic provides a replacement and assigns a retirement date. Continuing to respond is not the same as being fully supported. Anthropic warns that deprecated models are likely to be less reliable than active models, which are the fully supported and recommended ones.

For the email drafter, the fitting step is to move the workload to an active model, either the recommended replacement or another active one, without waiting for the last week. Active models are where the highest level of support and reliability is maintained.